**We run Claude for Excel through Amazon Bedrock. Does the label list our Owner set up in Claude apply to that add-in too?**

Add-ins that use a third-party platform, such as Amazon Bedrock or a gateway, have their own settings, so look there for that deployment. The list an Owner manages through sensitivity label blocking (beta, Enterprise plans) applies in Claude for Excel, PowerPoint, Word, and Outlook to members who are signed in to the add-in with an account in your Claude organization. For those members, Claude doesn't work with content carrying the blocked Microsoft Purview sensitivity labels. This scope differs from the Microsoft 365 connector, where blocking covers everyone using a work or school account from the connected Microsoft Entra tenant.